**Two Ways to Read a .docx File, Compared**

The docx skill, an example set of instructions for Claude printed in Anthropic's guide "How to create Skills" (November 19, 2025), describes a .docx file as essentially a ZIP archive containing XML files and other resources. It offers two methods for reading one, and the choice depends on what is needed from the file.

| | Text extraction | Raw XML access |
|---|---|---|
| Use it for | Just reading the text contents | Comments, complex formatting, document structure, embedded media and metadata |
| Tool | pandoc | The skill's `unpack.py` script |
| What Claude reads | A markdown file | The raw XML contents |

**Text extraction.** Pandoc converts the document to markdown. The skill credits it with excellent support for preserving document structure and notes that it can show tracked changes. Three values are available for `--track-changes`: `accept`, `reject` and `all`.

```bash
pandoc --track-changes=all path-to-file.docx -o output.md
```

**Raw XML access.** For the features in the right-hand column, the document must be unpacked first:

```
python ooxml/scripts/unpack.py <office_file> <output_directory>
```

The skill identifies three key locations in the unpacked file. The main document contents are in `word/document.xml`. Comments that document.xml references are stored in `word/comments.xml`. Embedded images and media files sit in the `word/media/` folder. Within the XML, tracked changes are marked by two tags, `<w:ins>` for an insertion and `<w:del>` for a deletion.

A request to read what a report says therefore calls for pandoc, while a request concerning its comments or embedded images calls for unpacking.